Lucía wrote a small script that Claude Code runs as a hook around shell commands, but it only has work to do when the command is a git command. Launching it for every directory listing and test run spawns processes for nothing, and she wants it to start only when it is relevant.

Claude Code 2.1.85 added a conditional `if` field for hooks. The field filters when a hook runs, and it is written in permission rule syntax, the pattern format of Claude Code's permission rules. For Lucía's case, the value is:

```
Bash(git *)
```

With that rule in the hook's `if` field, the hook runs for Bash commands matching `git *` and is skipped otherwise. The stated benefit of the filter is reduced process spawning overhead.